**Incident review: 400 errors after a Java service added client-side fallback**

*Background.* Our Java service calls the Claude API with streaming and uses client-side fallback, the beta SDK middleware that retries a refused request on a list of fallback models. Each item in that list is called an entry.

*What happened.* Some refusals that should have been retried ended in 400 errors instead.

*Cause.* A retry sends the original request's settings, and the fallback model might not accept them. Our requests used fast mode, `speed: "fast"`, which is a common cause of a 400 on the retry. The first step in any such case is to read which field the error names.

*Remedy.* The general fix is made on the fallback entry: give the field that the error names another value, or `null` to remove it.

*A limit we found while fixing it.* In a stream, the Java SDK applies only `model` and `speed` from an entry, and the TypeScript, C# and Ruby SDKs behave the same way. An entry's `speed` therefore takes effect in our streams, but a second setting that we had placed on the entry was ignored. For a setting like that, the choices are to put the value on the request itself or to turn off streaming for that request. We moved it to the request.

*Verification.* We read the response's `model` field and its `fallback` blocks, which show which models ran, and confirmed that the fallback model had answered.